Two things must be true for a given Claude Managed Agents event to reach your server. First, the address has to meet the URL constraint: HTTPS, port 443, and a hostname that resolves publicly. Second, the endpoint has to be subscribed to that kind of event. An endpoint subscribed only to `session.status_idled` is not sent `vault_credential.refresh_failed`. Both settings belong to webhook endpoint registration in the Console, where subscriptions are made per `data.type` value.